**The 400 names a keyword I never typed. Where did it come from?**

*I forwarded an MCP server's tool schema to Claude as a strict tool.*

It may have arrived with the schema. In Claude structured outputs, most keywords that aren't part of JSON Schema return a 400 error that names the keyword. OpenAPI's `nullable` and a custom `x-order` are two examples. An MCP server's schema sent as a strict tool (`strict: true`) is one known origin of such keywords. Others are Pydantic's `json_schema_extra`, Zod's `.meta()`, and ArkType's `.configure()`. Search the final schema for the keyword in the error message and remove it before sending. Some rules differ on Claude 5.5 and earlier models.